`StatusCode` on an `*anthropic.Error`, the Claude API Go SDK's type for non-2xx responses, holds the HTTP status of the failed request. A value of 404 points to a bad model ID or resource and is not retryable. A value of 429 calls for backing off and retrying, with one exception: a 429 caused by a monthly spend cap is not retryable.

```go
switch apierr.StatusCode {
case 404:
    // bad model ID / resource
case 429:
    // back off and retry
}
```